An integration contractor has tested a new link thoroughly and everything passes. The customer asks what could still stop it months from now, when the whole plant is using it.

If the link is a tier 1, 2 or 3 connector, the failure table in Claude for Manufacturing's custom-connector skill lists two causes. The first is token expiry, and the renewal path should be named at handover. The second is vendor API version changes, which arrive with no warning; the surface needs re-testing when they do. Tier 3 connectors carry one more risk: rate limits, which get hit under real load rather than in testing. For a tier 3 build, the contractor's clean test results therefore do not settle the rate-limit question.